**Could someone show me actual Python for catching tool failures in a Claude agentic loop? I get the idea but keep fumbling the dictionaries.**

With the Anthropic Python SDK, wrap each tool execution in `try/except Exception as exc` and append a `tool_result` dictionary in either branch. Below, `run_tool` is your own function that executes a tool by name, and `response` is Claude's latest reply:

```python
tool_results = []
for block in response.content:
    if block.type == "tool_use":
        try:
            result = run_tool(block.name, block.input)
            tool_results.append({
                "type": "tool_result",
                "tool_use_id": block.id,
                "content": json.dumps(result),
            })
        except Exception as exc:
            tool_results.append({
                "type": "tool_result",
                "tool_use_id": block.id,
                "content": str(exc),
                "is_error": True,
            })
```

The success branch serializes the result with `json.dumps(result)`. The failure branch sends `str(exc)` as the content and adds `"is_error": True`.